**Q: My company set up some telemetry for Claude Code. What do they receive from my sessions, and can I check for myself?**

If your organization sets an OpenTelemetry collector in the Enterprise Admin Console, Claude Code sends it telemetry about your sessions while you're signed in. It includes your computer user name and usage figures such as token counts. The organization chooses what else it includes:

- With End-user attribution on: your sign-in name or email
- If computer names are collected: your computer's name and ID
- If content is captured: your prompts, Claude's responses, and tool inputs and outputs

To see where the telemetry goes and what it contains, run `/status` in Claude Code and read the Telemetry row.